**Detecting changes to a Claude Tag workspace**

An integration that tracks Claude Tag Slack workspaces through the beta Claude API can use a timestamp as a signal to re-read a workspace. Every setting change advances that timestamp, but changes to data absent from any response can advance it too, so a newer time is a prompt to fetch the workspace again rather than evidence of a new setting. A Bundle being attached or detached leaves it unmoved on its own. The timestamp is the workspace object's `updated_at` field.